**Q: My understanding is that cim-builder keeps top customers unnamed before a letter of intent. Correct? And what else goes in that section?**

That is correct. In the cim-builder skill from Anthropic's Investment Banking plugin, the Customers & Sales section of a Confidential Information Memorandum (CIM) includes a top customer analysis that is anonymized if the process is pre-LOI, meaning before the letter of intent. The section has four other components: a customer overview by number, segment and geography; customer concentration and retention metrics; the sales process and go-to-market strategy; and pipeline and backlog. The skill allots 3-5 pages to Customers & Sales.